**`EADDRINUSE` during a terminal OAuth login**

An `EADDRINUSE` error while signing in to an MCP server from a terminal indicates that another process already holds the callback port. Giving every instance its own fixed port avoids the clash. Port `0` is a second remedy: it lets the operating system assign an ephemeral port, but only suits authorization servers that support dynamic redirect-URI registration.

```sh
export MCP_OAUTH_CALLBACK_URL=http://127.0.0.1:0/oauth/callback
```

The conflict arises when two MCP Inspector CLI or TUI flows run at once on their shared default callback port.